# Questions and answers: Claude Code request timeouts

**Will `API_TIMEOUT_MS` cut off a long streaming answer?**
No. In Claude Code it is the number of milliseconds each request attempt has to receive its response headers, 600000 by default. How long a streaming response runs after the headers arrive is outside its scope. Increase it when the network or a proxy is slow.

**Which setting controls the wait for a stream to begin?**
`CLAUDE_STREAM_FIRST_BYTE_TIMEOUT_MS` sets a deadline in milliseconds for the first response byte of a streaming request. It is unset by default and works on v2.1.242 or later.

**A non-streaming request keeps timing out. Do more re-sends help?**
They don't when the response takes longer to generate than the timeout allows, because every re-send times out again. Limit them with `CLAUDE_CODE_NONSTREAMING_TIMEOUT_RETRIES`, available from v2.1.285 and unset by default. The request fails once it reaches the limit, so a low number gets you the failure sooner:

```bash
export CLAUDE_CODE_NONSTREAMING_TIMEOUT_RETRIES=0
```

**A connection stalled before Claude produced anything. What follows the abort?**
If Claude hasn't completed a block of text or a tool call, and hasn't started one after finishing its thinking, Claude Code either retries the request or ends the turn with an error. For example, a second stall after thinking has finished but before any text or tool call ends the turn with `The response stalled before a response was produced`.

**What if the stall came after the answer was complete?**
An abort after Claude has finished the response doesn't produce a failed turn. Claude Code ends the turn normally.